**Q: I just started using Claude for Financial Advisors. If our CRM has no risk profile for a client, I assume `/pre-meeting` works one out from what they hold?**

It is told not to. In Anthropic's plugin, the `/pre-meeting` prep doc opens its numbered sections with Client Snapshot, which covers household, AUM (assets under management), tenure and risk profile. When no connected system returned a value for a row such as tenure, last review date or risk profile, that row reads "— pending [connector]". The skill forbids a figure or profile inferred from the holdings.

The softer material goes in the next section, Relationship Signals: client concerns and sentiment, life events, upcoming personal dates such as birthdays and anniversaries, and proactive talking points. Each signal there is cited to where it came from.